# Questions about how sessions end on a Claude Code self-hosted runner

The self-hosted runner executes Claude Code cloud sessions on your Linux or macOS hosts. Self-hosted environments are in public beta on Team and Enterprise plans.

**Does anything stop a stuck session by default?**
The wall-clock safety limit, `--kill-session-after-min <n>`, defaults to `0`, which disables it. Set it to a number of minutes, or set `SELF_HOSTED_RUNNER_MAX_LIFETIME_MS` in milliseconds. On v2.1.260 or later, reaching the limit releases the session first, and termination follows only if it is still on the runner after a grace window.

**Can my host hold an idle session forever?**
No. A host holds an idle session by continually changing the file named in `--hold-idle-file`, but `--max-hold-min <n>` releases the session N minutes after it went idle regardless. The default is `1440` minutes, the variable is `SELF_HOSTED_RUNNER_MAX_HOLD_MS`, and both flags require v2.1.311 or later.

**Why does my hold have no effect?**
Compare `--max-hold-min` with `--release-idle-session-min`, the inactivity period after which a session's slot is released. With a release time of 30 minutes, a maximum hold of 30 or less holds nothing. A maximum hold of `0` turns the hold off.

**Where do lifecycle hook scripts go?**
Put them in a directory and name it with `--hooks-dir <path>` or `SELF_HOSTED_RUNNER_HOOKS_DIR`, which is unset by default.

**How long may the `post-session` hook run?**
It gets 60 seconds by default, on every session end, and runner shutdown counts as one. Change the budget with `--post-session-hook-timeout-sec <n>` in seconds or `SELF_HOSTED_RUNNER_POST_SESSION_HOOK_TIMEOUT_MS` in milliseconds.